Jonas writes alerting rules for a hospital supplier's infrastructure. His wrapper script relaunches the proxy for Claude Code sessions after any failure, and last night it relaunched in a loop without success. He wants to tell hopeless failures from the rest.

The exit status of `claude self-hosted-agent-proxy run`, which starts the self-hosted Agent Proxy, gives him that signal. Status 78 is a refusal that restarting won't fix, for example a missing Agent Proxy key or a mistyped `run` command. His script should stop retrying and alert a person. Status 2 marks a missing or invalid setting, or an unusable log file or hooks folder. Status 1 covers every other startup failure, such as a download that failed or a CA file the proxy can't load, so Jonas should look at the specific cause.